To save disk space, the developer of a hiking-route planner keeps only the final text of each Claude response. He assumes that the guidance a stronger model gave along the way can be looked up from Anthropic later if a route needs debugging.

It can't. With the advisor tool (beta, header `advisor-tool-2026-03-01`), where an executor model consults an advisor model mid-generation, the advisor's output is returned in the API response, and nothing is stored server-side afterward. The tool is eligible for zero data retention (ZDR), although restrictions apply to Covered Models.

If he wants the guidance for debugging, he saves the `advisor_tool_result` block from the response's `content` when it arrives. The choice of advisor matters as well: `claude-opus-5-6` returns encrypted advice that his application can't read, whereas `claude-opus-4-8` returns advice he can read himself.